For a university course-timetable builder, a developer wants Claude to reason through room conflicts before replying. The team is moving from an older model to Claude Opus 4.6, and the existing request sets a token budget for reasoning. On the Claude API, the right shape of the `thinking` parameter depends on the model.

For Fable, Mythos 5/5.1/5.2, Opus 4.6 and later, and Sonnet 4.6 and later, use the adaptive type. In the Python SDK that is:

```python
thinking={"type": "adaptive"}
```

Older models take the enabled type with a budget, where `N` stands for the number of tokens: `thinking: {type: "enabled", budget_tokens: N}`.

The timetable builder should therefore switch to adaptive as part of the move. If it later adopts Claude Opus 5.5, Claude Opus 5.6 or Claude Sonnet 5.6, `budget_tokens` returns a 400 error there.